**Why snapping a stray coordinate to the edge is a mistake**

Clamping a coordinate, meaning moving it to the nearest valid pixel, produces a click somewhere Claude didn't choose. A desktop driver for the beta computer toolset should reject a point with a negative value, or one at or past the screenshot's width or height. In Anthropic's TypeScript SDK the rejection is a thrown `ToolError`; Python drivers raise the class of the same name from `anthropic.tools`.

```typescript
import { ToolError } from "@anthropic-ai/sdk/helpers/beta/toolsets";

const [x, y] = coordinate;
const { width, height } = { width: 1280, height: 720 }; // screenshot size
if (x < 0 || x >= width || y < 0 || y >= height) {
  throw new ToolError(`[${x}, ${y}] is outside the ${width}x${height} screenshot`);
}
```